A veterinary clinic chain books appointments in a desktop program that offers no programmatic interface. A contractor has started hand-writing a loop that grabs screen images and replays mouse clicks for `claude-opus-5-6`.

The Claude Python and TypeScript SDKs have a beta class for this job: `BetaAbstractComputerToolset20260801`, which serves the computer use tool. Through that tool Claude receives screenshots of a desktop and uses the mouse and keyboard. The contractor supplies a driver, which is a subclass with one method for each tool, such as `screenshot` or `left_click`. There are 17 tools in total.

A partner's driver is the place to start. For writing one from scratch, the claude-quickstarts repository has a minimal example in Python and TypeScript at `https://github.com/anthropics/claude-quickstarts/tree/main/computer-toolset`. It controls a desktop over VNC and isn't production code.